A developer building a contract-drafting assistant wants to write his own tool-running process with the official SDK, instead of using the `ant` CLI's worker. He finds ready-made samples under "Run the SDK worker inside the sandbox" and plans to drop one unchanged into each session's container on his self-hosted Claude Managed Agents server.

Those samples don't work there as they are, because they read the environment key. In production on a self-hosted server, `ANTHROPIC_ENVIRONMENT_KEY` stays out of session containers, since the server accepts it for every session in the environment. Each container gets the work item's secret instead, which is valid for that one session only. The secret sits in a file that only the container's user can read, and `ANTHROPIC_WORK_SECRET_FILE` holds its path. His worker has to fit that setup, and it should be built on the latest SDK version.